Holding zero data retention (ZDR) on Claude Models on Google Cloud (Anthropic managed) doesn't settle which models a ZDR workload can use. Some models come with a 30-day retention requirement that is lifted only for organizations that qualify, which the Anthropic account representative can confirm. Organizations that don't qualify can keep the workload on a model free of the requirement or reach the model another way. The models in question are called Covered Models, and they include Claude Opus 5.6.